A bookkeeper's small script saves Zoom bills into a shared folder each month. The developer who maintains it is moving to the newer version of the download call and wonders whether the app will need a new permission for it.

It will not need a different scope string. In the granular scopes reference of the Zoom plugin from Anthropic's knowledge-work-plugins repository, two Zoom Billing endpoints, Download an invoice file and Download an invoice file (v2), are listed with the same OAuth scope:

```
billing:read:download_invoice_file:master
```

That scope is shown only with the `:master` suffix for both versions. An app that already requests it for the original endpoint has the scope that the reference lists for v2 as well.